Flashing a Cardputer will not start until a person has pressed the buttons that put it in download mode, so someone must tell the user when to act. The cue is the log line `Enter download mode`, or an apparent wait at the FLASH stage. At that point Claude is to pause, explain the button steps, and hold off on continuing, retrying or trying any software workaround until the user reports a dark screen. Relaying and waiting also apply to any `Manual reset` prompt that follows. These requirements are set by the m5-onboard skill of the cwc-makers plugin.